**`name` and `description` in a Claude Code output style**

`name` and `description` are optional frontmatter fields in a Claude Code output style, the Markdown file that sets Claude's role, tone, and response format. `name` gives the style its name and defaults to the file name when omitted. `description` says what the style is. Claude Code displays both values in the `/config` picker, the menu where a style is chosen under **Output style**.

```markdown
---
name: Diagrams first
description: Lead every explanation with a diagram
---
```